**Q: What does one `orgPluginSettings` entry look like in Claude Desktop on 3P? Field names, please.**

Each entry targets one MCP server delivered by a plugin. `serverName` is required and must match the name that the plugin declares, capitals included. `tools` is an array of per-tool approval locks. Every lock needs two fields: `toolName`, the MCP tool name as the server reports it, and `permission`, which is one of `allow`, `ask` or `blocked`.

The server and tool names below are placeholders:

```json
{
  "orgPluginSettings": [
    {
      "serverName": "TicketServer",
      "tools": [
        { "toolName": "search_tickets", "permission": "allow" },
        { "toolName": "update_ticket", "permission": "ask" },
        { "toolName": "delete_ticket", "permission": "blocked" }
      ]
    }
  ]
}
```

Copy the spelling of the server name from the plugin's declaration, because `ticketserver` is not the name that a plugin declaring `TicketServer` uses.